One blanket rule, "three tries per change, then move on," sits at the top of a planning sheet for cheapening a municipal recycling Q&A bot built on Claude. An eval-driven cost-reduction search doesn't work that way, because each lever has its own stop signal. Here the incumbent is the best configuration so far, and the noise band is the eval's chance variation.

- **Prompt rounds** end when two consecutive variants fail to beat the incumbent beyond the noise band, or at the cap of about 3-4 rounds per model.
- **Effort cuts** stop inside the noise band, since each step down saves less while variance grows.
- **The model×effort walk**, which probes cells pairing a model with an effort level, ends when no unprobed cell projects under the incumbent's cost and the extension trigger is quiet.

The developer replaces the single line on the sheet with these three.